A rule like "remove cells with <500 genes" breaks down across single-cell RNA-seq experiments, since ranges change with the protocol, characteristics change with the tissue, and gene counts change with the species. Such a fixed threshold is also arbitrary and is not driven by the data. For these reasons `scverse_qc_guidelines.md`, in the single-cell-rna-qc skill of Anthropic's bio-research plugin, prefers a measure that withstands outliers and adjusts to each dataset: MAD, the Median Absolute Deviation.